**Whose ID represents the caller in a grant**

Calls from an inline agent or an outcome evaluation are represented by the ID of the session's agent. Other calls carry the ID of the agent that makes them, for example `agent_011CYm1BLqPXpQRk5khsSXrs`. In a Claude Managed Agents workload authorization grant (beta; a JWT that Anthropic signs for a token request), Anthropic writes this value to `agent_id`. It also combines the value with the customer's `tenant` ID to form a longer agent identifier, the `sub` claim.